**Evidence that a gateway returns `safeguard_results`**

An operator can confirm that an LLM gateway hands back `safeguard_results` to Claude Code auto mode sessions with a short test: run `claude --permission-mode auto`, look at `/status`, have Claude run a shell command, and look again. Success looks like a command that ran and an **Auto mode server** row that read `Enabled` on both occasions. Only streaming is exercised this way. Non-streaming responses need their own review for the same fields, and verifying tool-use IDs takes a comparison of a logged request from the gateway.